For everyday tasks that call for both speed and intelligence, Anthropic released a balanced model on February 17, 2026. Its notable gain was in agentic search, where performance improved while token consumption went down. It arrived with support for extended thinking, plus beta access at launch to a context window of 1M tokens. The model is Claude Sonnet 4.6.